The Refusals and fallback reference for Claude Platform is a lookup resource for the Claude API. It covers three connected topics: refusals, fallback, and fallback credit. For each one, it gives the fields, the rules, and the limits. A separate guide, titled Refusals and fallback, explains what refusals and fallback are and how to handle them, while the reference is where a developer checks exact details.